**Editing exercise: trim this prompt before round 2 runs**

In eval hill-climbing, the `/claude-api hillclimb` workflow for improving a Claude-powered app, each round makes one change and scores it on a fixed eval. Here is a proposal for an invoice-parsing app. It adds a system prompt file that did not exist before. Decide which lines should survive.

```
1. Be careful when reading the invoice.
2. Think step by step.
3. When an invoice shows both a subtotal and a total, report the total.
```

*Answer.* Keep line 3 and delete lines 1 and 2. This is the de-fluff pass, done before any proposed change is applied. It strips platitudes, restatements of default behavior, and advice that gives nothing operational to act on. "Be careful" and "think step by step" are typical cases. The pass is repeated every round, because each such sentence looks sensible alone and they accumulate one by one.

*Recording it.* The trimmed edit is saved as `v2/change.patch`, which documents what round 2 altered and allows a clean revert. Since the file has no earlier version, the old side of the diff is `/dev/null`:

```diff
--- /dev/null
+++ b/prompts/invoice.md
@@ -0,0 +1 @@
+When an invoice shows both a subtotal and a total, report the total.
```

*If the user signs off on each round.* With `approve_each_round` set, the diff and a one-line rationale go to the user first, and the eval waits for a yes. Suppose the reply is "no, the accounts team wants the subtotal." Round 2 then counts as reverted, and that reason is written into `change.md`.